**One project or two after an import**

To end up with a single project when an import into Claude Desktop on third-party (3P) creates a same-name duplicate, you want the imported chats and sessions moved into the project you already had and the duplicate removed. That option is **Merge into existing**. To hold on to two distinct projects, with the imported one showing a number in its name such as **Northwind (1)**, pick **Keep separate**. Bear in mind that once you keep a project separate, the app stops presenting the merge offer for it.